**Memory tool in the Go, Ruby and PHP SDKs**

The Claude API memory tool has no helper in the Go or Ruby SDK, so the examples for those languages run the tool-use loop themselves, executing each `tool_use` request and returning a `tool_result`. PHP takes another route and wraps your handler closure in its generic `BetaRunnableTool`. All three examples keep memory in an in-memory demonstration store that skips path validation. For production, replace that store with your own storage and add checks that reject paths outside `/memories`.